To tidy up a mock interview coach, a developer plans to send the beta for backup-model retries only on turns with difficult questions and skip it on small talk. The app resends the full conversation to the Claude API each turn.

That plan breaks as soon as a retry happens. With server-side fallback, a beta feature, the API retries a refused request on another model, and the response can contain a `fallback` block. Once that block is part of the history, any request that lacks a `server-side-fallback` beta is rejected with a 400 `invalid_request_error` saying that the input tag `'fallback'` matches none of the expected tags. The topic of the newest message makes no difference.

Set the beta, such as `server-side-fallback-2026-07-01`, in the one place where the coach builds its requests, so that it goes out on every request of the conversation.